**A solo developer who wants a second pair of eyes**

Ngozi is the only programmer at a small logistics firm. She maintains a Python script that sorts delivery records and has inherited an older service written in Java. With nobody at the next desk, she talks through bugs out loud to an empty room.

Claude, Anthropic's AI assistant, can fill that seat as an extremely helpful "pair programmer," meaning a partner who works through code alongside the person writing it. Python is the language Claude is best at, so the delivery script plays to its strength. The Java service is also within reach, because Claude knows how to code in all major programming languages. Ngozi can share a function with Claude and ask, "Why does this Python loop skip the last record?" Later she can bring a Java method and ask Claude to help her rewrite it.